AI Fluency for Students is a course offered on Claude Academy. It opens with a lesson titled "Welcome to AI Fluency for students", which is built around a video. That first lesson has two learning goals: by the end of it, a learner should understand what content the course covers and should be able to explain why AI Fluency is an essential skill for students.